# Worked example: tightening a Claude Desktop on 3P rollout delivered by a bootstrap server

A team runs Claude Desktop on 3P (third-party mode) and returns its managed configuration from a bootstrap server. It wants Auto mode, where Claude decides which actions need approval, to review more shell commands, and it wants no bypass mode.

```json
{
  "autoModeEnabled": true,
  "disableBypassPermissionsMode": true,
  "autoModeRules": {
    "classifyAllShell": true
  }
}
```

**Step 1: shell commands.** Permission rules can allow Bash or PowerShell commands. With `classifyAllShell` set inside `autoModeRules` (version 6.28899.2 and later), Auto mode suspends those rules, and a larger share of Claude's commands waits for the check.

**Step 2: bypass mode.** `disableBypassPermissionsMode` is off by default and has existed since version 1.46388.1. Turning it on takes the bypass permissions mode out of Code sessions and tasks, which means Claude always follows the permission policy.

**Step 3: delivery.** `autoModeRules` requires consent. Because a bootstrap server supplies it here, each user has to approve the value before it applies. The exception is a server address set by machine-scoped device management, and `trustBootstrapDelivery` overrides the default. The team could also avoid the approval by setting the value in an MDM profile, the local configuration file or the Enterprise Admin Console.

**Step 4: the browser.** A colleague asks whether `autoModeEnabled` matters for "Skip all approvals" mode, which `skipApprovalsEnabled` allows. In that mode, Claude in Chrome stops asking about most websites only if `autoModeEnabled` is `true` and the model supports Auto mode. In this rollout `disableBypassPermissionsMode` already turns that mode off.